Some phrases occupy space in an email without carrying meaning, and Claude is told to cut them from a small business owner's outreach. Manufactured enthusiasm reads as fake, which removes "excited to." Looking generated at a glance removes "synergy," "align" and "unlock." Nobody speaks the words "leverage," "utilize" or "solutions," and hardly any owner talks in the corporate register of "reach out," "circle back" or "touch base." These judgments come from the Slop Test in the outreach-composer skill of Anthropic's small-business plugin.